**A token fetched once at startup does not last**

Fetching a single identity token from SPIRE at startup is not enough for a long-running workload that federates with the Claude API. With no lifetime configured, that token expires after 5 minutes, so fresh ones have to be obtained continuously, for example by running the spiffe-helper sidecar next to the workload. The five-minute figure is SPIRE's built-in default lifetime for a JWT-SVID, the signed JSON Web Token form of a SPIFFE identity.